Akua builds an agent for a property management company, and one of its custom tools files repair orders. She wants a person asked before that tool runs, and she wants the rule to live in her Terraform configuration.

Version 0.2.0 of the Anthropic Terraform provider (2026-12-15) made this possible by adding `permission_policy` to the custom tools of `anthropic_beta_agent` and `anthropic_beta_bedrock_agent`. Custom tools now take it the same way toolsets do. It accepts three values, each written as an object: `{ always_allow = {} }`, `{ always_ask = {} }` or `{ auto = {} }`.

On the repair-order tool, Akua writes:

```hcl
permission_policy = { always_ask = {} }
```

The setting works on either agent type, so an agent she later defines with `anthropic_beta_bedrock_agent` can carry the same line.